A security operations analyst at a software company faces a split picture. Office staff use Claude Enterprise while engineers work on the Claude Platform, and he wants one place to see who signed in, what administrators did and which settings changed across both.

Activity events from the Claude Compliance API address this. The API gives enterprise security and compliance teams programmatic access to Claude data and powers the partner integrations that Anthropic introduced on May 21, 2026. Its activity events cover both Claude Enterprise and the Claude Platform, and they include user logins, admin actions and configuration changes. Anthropic says this gives security teams a unified view of how Claude is used across the organization. The coverage differs from the API's other data type, conversation content, which comes from Claude Enterprise.